# Design note: traffic to a server that hosts an unpinned marketplace for Claude Desktop on 3P

**Scope.** This note describes the requests that a git server or HTTPS host receives for a plugin marketplace with no pin, where devices follow the latest published version.

**Origin of requests.** Marketplaces in `allowedPluginMarketplaces` are fetched by the device's host operating system and not from inside the sandbox VM. The device must reach the server, yet `allowedEgressHosts` needs no entry for it. Any marketplace credential is confined to this fetch; the VM and the model never see it.

**Checks.** For each marketplace, a device asks the git server for the latest commit, or requests `marketplace.json`, no more often than once every 10 seconds.

**Downloads after a change.** A new commit causes every device to clone the repository again. Any altered byte in a hosted `marketplace.json` causes each device to download the archives needed for the plugins it uses, and versions before Claude Desktop 19.39161.0 download every listed archive. Keep timestamps out of the file for this reason. A new zip at an unchanged URL goes unnoticed until `marketplace.json` itself differs.

**Plugin previews.** In Claude Desktop 20.10192.0 or later, a user may open the page of a plugin they haven't added. If its files are in an archive or another repository, the device fetches the marketplace again and downloads the plugin to display its contents. Nothing is installed, and the download is deleted afterward.

**Outages.** A slow server delays a session by a bounded amount: up to 5 seconds for an answer and up to 30 seconds in total, after which the local copy is used. Following a failed or unanswered check, or a version that doesn't install, new sessions leave the marketplace alone for five minutes. From Claude Desktop 19.28495.1, a day of failed checks puts "Couldn’t update this marketplace for over a day" and the reason on the **Plugins** page.